# Briefing: Informal, Missing and Inconsistent Answers in the litigation-legal Setup Interview

Anthropic's litigation-legal plugin builds a practice profile through its `/cold-start-interview` skill. The skill gives Claude distinct instructions for answers that are informal, absent or in conflict.

**Informal processes are recorded as they are.** Conflicts clearance on the solo path is the clearest case. A solo lawyer's check is usually memory plus a look at the client list, and the skill calls that fine and asks Claude to capture what the lawyer does.

**Missing exemplars prompt an offer.** For solo house style, the skill requests three seed documents (exemplars for Claude to learn from): a recent client update letter or email, a retainer or engagement agreement, which may be redacted, and a hold notice if one was issued. When no client-update exemplar or retainer has been uploaded, Claude is to offer to write the house-style rules up as a standalone memo that the lawyer can reuse.

**Inconsistencies are raised before anything is saved.** Ahead of committing the plugin config, Claude is told to go back through all captured answers in order. Contradictory answers, such as "fight everything" alongside "settle quickly," are both shown to the user, who is asked which governs. Names, dates or thresholds that drifted between sections have their final value confirmed. Skipped gaps are pointed out if the user might want to fill them now instead of through a later `--redo` run.

**Two omissions get special treatment.** When the role is `firm-associate`, the skill describes the pivot fact (the fact the case turns on) and the seed brief (a prior brief in house style) as load-bearing. Claude must double-check that both were captured and, if either is absent, name it explicitly before writing the profile.